"A guide to the anatomy of effective commerce agents" is an engineering post, at https://claude.com/blog/the-anatomy-of-effective-commerce-agents, that explains how the shopping agent and merchant agent of the open-source Claude for commerce blueprint are built and why. Its topics include the single-agent-with-skills design, UI components exposed as tools, safety enforced by the harness, prompt caching, memory, and evals.